The clearance skill of the `ip-legal` plugin in Anthropic's claude-for-legal repository does first-pass trademark clearance: a knockout search and an initial likelihood-of-confusion review of a proposed mark. The user runs the command followed by the mark in quotes:

```
/ip-legal:clearance "APEXLEAF"
```

Three things come back: a knockout-hit list, a likelihood-of-confusion factor analysis, and flags for attorney review. The output is not a go/no-go decision on the mark.